Thariq Shihipar's example prompt for pitches and explainers, the artifacts he builds after implementation to get approvals, is given in his July 6, 2026 field guide to Claude Fable 5: "Package the prototype, the spec, and the implementation notes into a single doc I can drop in Slack to get buy-in. Lead with the demo GIF." It asks Claude to merge three existing artifacts into one document and to put the demo first.